**Our file uploads to Claude were written in Ruby back in the beta days. Should we leave that code alone or update it?**

Update it. The Files API has left beta, so Ruby code that sends the beta header `files-api-2025-04-14` should be migrated to `client.files`, which needs no beta header. There is one prerequisite: the Anthropic Ruby SDK must be at version 1.64.0 or later, so upgrade first if you're on an earlier release. Then move the file calls over to `client.files` and stop sending the header with them. That namespace offers `upload`, `download`, `list`, `retrieve_metadata` and `delete`. A migrated upload of a PDF from disk looks like this:

```ruby
require "pathname"

file = client.files.upload(
  file: Anthropic::FilePart.new(Pathname("report.pdf"), content_type: "application/pdf")
)
```